A biostatistician at a cancer center prefers a desktop window to a command line and wants Claude to edit analysis scripts that handle patient data. He opens the Claude app on his computer and finds that coding is switched off. The center is on Claude Enterprise and has applied the HIPAA configuration, the setting that brings Claude Code (local mode) and Cowork (local mode) under its Business Associate Agreement (BAA) with Anthropic.

What he needs is Claude Code in the Code tab of Claude Desktop. It counts as local mode and is covered under the BAA, so it can be used to process protected health information (PHI). It is off by default under the configuration, however, and he can't change that as a member. An Owner has to turn on Desktop in Organization settings > Claude Code. Features inside the Code tab become available after that step.